Priyanka's platform team at an online grocer has dashboards for every internal service except Claude. She wants to see how much the company's Claude Enterprise surfaces are used and how they perform, next to everything else her team monitors.

OpenTelemetry export does this. It sends operational telemetry to an organization's observability stack: usage patterns, performance, and on some surfaces conversation content. Because Priyanka's team already runs such a stack, the job is a routing task. The export is optional, and it answers "how it's running." It complements the Compliance API, which answers "what was said" and carries activity feed events, chat data, and file content. When a colleague proposes treating the telemetry as the company's conversation archive, Priyanka declines: the Compliance API, not telemetry, is the record to rely on for content.